A market research firm records only the first half hour of its Zoom focus groups. Its backend engineer, Omar, wants the server to end the incoming feed in an orderly way at that point. The March 2026 notes in the RTMS manual WebSocket example of the Zoom plugin (anthropics/knowledge-work-plugins) say that STREAM_CLOSE_REQ and STREAM_CLOSE_RESP let the backend terminate an RTMS stream cleanly. The request is `msg_type` 21 and the response is 22.

The request goes over the signaling WebSocket, the control connection, and names the stream by its `rtms_stream_id`. Omar can call the example's function when his timer fires; `signalingConnections` is the map of open signaling sockets by stream ID:

```javascript
function closeStream(streamId) {
  const signalingWs = signalingConnections.get(streamId);
  if (!signalingWs) return;

  signalingWs.send(JSON.stringify({
    msg_type: 21, // STREAM_CLOSE_REQ
    rtms_stream_id: streamId
  }));
}
```